Nadia found the same test-running logic pasted into three places in her Claude Code plugin: a slash command, an agent and a script that fires on an event. She fixed a bug in one copy and forgot the other two.

The shared resources pattern solves this. As the plugin-structure skill (plugin-dev plugin, anthropics/claude-plugins-official) lays it out, common code goes in a `lib/` directory at the plugin root, and commands, agents and hook scripts all use it. For example, `commands/test.md` uses `lib/test-utils.sh`, `agents/tester.md` references it, and `hooks/scripts/pre-test.sh` sources it. A bash script loads the file through `${CLAUDE_PLUGIN_ROOT}`, the variable for portable path references within a plugin:

```bash
#!/bin/bash
source "${CLAUDE_PLUGIN_ROOT}/lib/test-utils.sh"
run_tests
```

The skill lists three benefits: code reuse, consistent behavior and easier maintenance.